A voice call in Claude Duet for Mac, started with "Talk with Claude" or Control-Command-T, doesn't always wait for confirmation: Claude may act on requests it hears without the user clicking "Send." There is an exception on Enterprise plans (private beta) and in some organizations, where requests heard while the user is in other apps wait for "Send."